**A 400 response when attaching a Claude Tag Bundle**

Status 400 is what comes back when the destination of a Claude Tag Bundle attachment is a Slack group direct message. That kind of conversation cannot take a Bundle; the supported destinations are Slack channels and Slack workspaces that have been set up. The rule belongs to `POST /v1/organizations/claude_tag/bundles/{bundle_id}/targets`, which the Claude platform's beta organization API calls Attach Bundle.